A solutions architect is building a scoring sheet for the model behind a planned coding assistant and looks for the requirements that a comparable company used. Anthropic's case study on Bito names three capabilities that made Claude match Bito's requirements. The first is reasoning, which the case study credits with giving Bito Wingman, Bito's coding agent, its agentic capabilities. The second is context management, which serves for navigating large codebases and interconnected files. The third is an approach to data protection that, in the case study's description, ensures no customer code is stored and no customer code is used for training models. The architect can turn these into three rows on the sheet: reasoning, context management and data protection, each marked as a claim from Anthropic's Bito case study.